During a final edit, a film post-production house holds its shot-logging add-on on a known build, then sometimes forgets to move on. A pipeline developer tracks these holds on a whiteboard and wants a report instead.

The Plugins API for Claude Enterprise organizations already exposes the state. Each plugin in the `GET /v1/organizations/plugins` response has three version fields:

```json
"served_version_id": "pluginver_01Km7tL4pR9xF5sU2zV3jP6q",
"served_version_pinned": true,
"latest_version_id": "pluginver_01Jd5sK2nQ8wE4rT6yU1iO3p"
```

`served_version_id` is the version members get, and `latest_version_id` is the newest one stored; both are `pluginver_` IDs. Here the plugin is pinned to an earlier version, so the newer one is stored but not served. The report can flag any plugin where `served_version_pinned` is `true` and the two IDs differ. A key with `read:plugins` is enough.